**Q: We disconnected our tenant from Claude's label blocking feature, so I assumed the consent in Entra was gone. It's still there. Where do I delete it?**

Disconnecting doesn't remove it. The approval given to Claude for sensitivity label blocking (in beta for Enterprise plans) has to be deleted in Microsoft Entra by an admin with at least the Cloud Application Administrator role:

1. Go to Entra ID > Enterprise apps.
2. Set the application type filter to All applications.
3. Open M365 Tenant Verification for Claude.
4. Go to Properties.
5. Click "Delete."

Check first whether other Claude organizations use the same tenant. Deleting the app removes the approval for every Claude organization connected to that tenant, not only yours.